# Worked example: a first eval suite for a changelog plugin

Priya has a working Claude Code plugin that writes `CHANGELOG.md`, and she wants to score it with `claude plugin eval`, which requires v2.1.269 or later.

**Attempt 1.** The command prints "No eval cases found". That message appears when no `<case>/prompt.md` or `<case>/case.yaml` exists beneath the eval directory in effect, or when `--case` and `--tag` filters match nothing. Priya used no filters and has no suite yet, so she moves to the plugin root and creates one:

```bash
claude plugin eval init
```

**Attempt 2.** The cases run, but Claude's attempts to write the file are denied. Built-in tools outside the read-only set need an explicit grant:

```bash
claude plugin eval . --allow-tools Bash Write
```

**Attempt 3.** Priya replaces the graders (the pass/fail checks) with her own `regex` check. `CHANGELOG.md` is now produced correctly, yet every case scores zero. She had written `target: files`, and `files` is the list of created paths. To match against what the file says, she changes the option:

```yaml
target: { source: file, path: CHANGELOG.md }
```

The same value works as the `focus` of an `llm` grader.

**Attempt 4.** Most cases are perfect and one scores slightly lower, and the command exits 1. The default `--threshold` is 1.0, which fails the command whenever any case is below perfect. Priya decides that 0.9 is the score she requires and sets it:

```bash
claude plugin eval . --allow-tools Bash Write --threshold 0.9
```

With every case at or above 0.9, the scores no longer cause the failure.